**What was the forced tool call for?**

The right substitute on a Claude model without forced tool use depends on the original purpose. If the aim was a reply in a fixed JSON shape, use structured outputs. For tool inputs that match their schema, strict tool use fits. When a particular tool should run, request it in a `user` message and verify afterward that Claude called it. In all three cases, the Claude API request uses `tool_choice` type `auto`.